Wen has just inherited a museum's collection-catalog codebase from a colleague who moved to another team. The handover notes are thin. The project has been reviewed by a plugin for months, and Wen asks whether any lasting lessons came out of those reviews.

The plugin is Verity by Codacy from the Claude marketplace, and its `learn` component answers that question. It lets the user view and manage the durable project knowledge that Verity has accumulated. The listing names four kinds: decisions, patterns, gotchas and conventions, all extracted from past analysis runs. The component is meant for when the user asks what Verity has learned, so Wen can put exactly that question in a session. Because `learn` covers managing as well as viewing, it is also where Wen would tend that knowledge.